**A rule the tool applies itself**

An IT administrator, Dmitri, supports developers who use Claude Code. He wants one restriction to hold in every session, and so far he has emailed everyone a paragraph to paste into their prompts. Some forget, and pasted text is still only something the model reads and weighs.

Dmitri needs a deterministic instruction. In Claude Code, that is an instruction the user configures and Claude Code itself, the harness around the model, applies instead of leaving it to the model. A hook, a deny rule and a managed setting are examples.

The choice depends on the rule. Hooks control what gets done, while deny rules and managed settings control what Claude Code can touch. By moving his restriction into one of these, Dmitri no longer depends on Claude's call on a given turn.